**Building a lead agent with two specialists in Python**

To let a `claude-opus-5-6` lead hand review and test writing to two saved agents in Claude Managed Agents (beta), put their IDs in the lead's definition. Doing so removes nothing: unless turned off, the lead can still define unsaved inline agents and run dynamic workflows. The block, whose type is unavailable on Amazon Bedrock, goes to the Python SDK's `client.beta.agents.create`:

```python
multiagent = {
    "type": "multiagent_20261001",
    "subagents": {
        "type": "enabled",
        "predefined_agents": [
            {"type": "agent", "id": reviewer_agent.id},
            {"type": "agent", "id": test_writer_agent.id},
        ],
    },
}

lead_agent = client.beta.agents.create(
    name="Engineering Lead",
    model="claude-opus-5-6",
    system="Delegate review to the reviewer agent and tests to the test agent.",
    tools=[{"type": "agent_toolset_20260401"}],
    multiagent=multiagent,
)
```